**Q: Our workspace has a bunch of agents and I'd only like a couple of them reachable from chat. How does the TypeScript MCP server for Claude Managed Agents limit that, and what actually gets blocked?**

Set `ALLOWED_AGENT_IDS` to the agents you want served. In this anthropics/claude-quickstarts server, `list_agents` then fetches exactly those agents and nothing else, while `get_agent` and `create_session` refuse any other `agent_id`. Sessions are covered too: every tool that takes a `session_id` retrieves the session first and refuses unless its agent is on the list, and that check runs before the send, interrupt, archive or stream. A refusal reads "not available through this server", and the wording is the same whether or not the ID exists.